**We call Claude Opus 4.1 through Google's managed offering. I've been planning our upgrade around the Claude API retirement schedule, since it's the same model. Is that date safe to use?**

Don't rely on it. For Claude Models on Google Cloud (Google managed), Google decides the lifecycle dates of the models it serves, and those dates may not match the Claude API schedule.

To find the retirement date that currently applies, open Google Cloud's "Anthropic Claude models on Agent Platform" page and plan from what it shows. Claude Opus 4.1 (`claude-opus-4-1@20250805`) is already marked deprecated on this offering, so check its date there. Anthropic's Model deprecations page explains what the Deprecated and Retired labels mean.